A university's shared Rust backend serves both an admissions helper and a campus-events digest, each with its own workspace. The API key that the backend was given isn't scoped to either one, so the code has to say where each call belongs.

With the Anthropic Rust SDK (the beta `anthropic` crate), a key that isn't scoped to one workspace can be used with the Claude API in two ways. The workspace can be named on each request's params:

```rust
let params = params.workspace_id("wrkspc_...");
```

Alternatively, the client is built with a default header, where `id` holds the workspace ID:

```rust
let client = anthropic::ClientBuilder::from_env()
    .default_header("anthropic-workspace-id", id)
    .build()?;
```

The per-request setter suits a service that alternates between workspaces. The header has one exception: the Admin API refuses `anthropic-workspace-id`, so a client built with it shouldn't make Admin API calls.